By default, Claude Tag is off anywhere a Slack guest is present. Getting it to answer in a channel that the workspace shares with another company (a Slack Connect channel) takes one of two values, and either gives it limited access there. An Owner or a Claude Tag admin may pick `Channel only`; `Full access` is reserved for an Owner. Both are values of `How should Claude work in channels with guests`, and the channel may hold the value itself or inherit it. Claude Tag is Claude's presence in a team's Slack channels.